The advisor's `model` setting accepts one of two values when Claude Mythos 5.2 is the executor in an advisor tool setup: `claude-mythos-5-2` or `claude-fable-5-2`. The advisor tool is in beta. An advisor left on Claude Mythos 5.1 or Claude Fable 5.1 returns a 400 error, so update the advisor together with the executor when migrating from Claude Mythos 5.1.